**Advisor tool: two models in one generation**

The advisor tool brings a second model into a Claude API generation while it is under way. The executor, which is the faster model, can consult the advisor, which is the higher-intelligence model, mid-generation. Because the advisor tool is a server tool, the consultation runs on Anthropic's infrastructure, and your application doesn't need handler code to support it.